**Q: We've been running long analyses on the Claude Team plan for scientists and one project needs far more capacity than our seats give us. What are our options?**

Your group can apply to AI for Science, Anthropic's grant program for ambitious research projects that need more credits than a seat provides. Groups on the Claude Team plan for scientists can request extra usage or API credits through it to support months of sustained work. The credits are not automatic: AI for Science is application-based, and applications are reviewed on merit. Anthropic says that it has backed hundreds of projects so far through the program, across institutions and scientific domains.